Two different phone numbers on one website is a contradiction described as "common and costly," and looking for such conflicts is one of five content checks in a small-business site audit. The other four look for stale prices, staff, service areas or copyright years; for a separate page per real service; for pages that answer questions customers would really type or say aloud; and for plainly stated price range, service area, hours and inclusions instead of facts buried in marketing prose. They appear in the seo-ai-visibility audit checklist of Anthropic's Small Business plugin.